Splitting a very long Claude Enterprise chat into smaller responses is a choice the caller makes. By default, the Claude Compliance API's `GET /v1/compliance/apps/chats/{chat_id}/messages` sends all of the chat's messages at once. To receive them in pages instead, add a page size:

```bash
curl --fail-with-body -sS -G \
  "https://api.anthropic.com/v1/compliance/apps/chats/claude_chat_01H5CWunD7RpVJ5bHa8RCkja/messages" \
  -H "x-api-key: $ANTHROPIC_COMPLIANCE_ACCESS_KEY" \
  -H "anthropic-version: 2026-10-21" \
  --data-urlencode "limit=100"
```

The response reports `has_more` along with the cursors `first_id` and `last_id`. The paging parameters are `limit`, `after_id` and `before_id`.